`permission_policy` for the Claude Managed Agents toolset `agent_toolset_20260401` has a recommended value, `auto`. The recommendation pairs that policy with the prebuilt tools enabled and with `web_fetch` and `web_search` disabled until a job requires one. Placing it in `default_config` applies it to all tools:

```json
{
  "tools": [
    {
      "type": "agent_toolset_20260401",
      "default_config": { "enabled": true, "permission_policy": { "type": "auto" } },
      "configs": [
        { "name": "web_fetch", "enabled": false },
        { "name": "web_search", "enabled": false }
      ]
    }
  ]
}
```